Narrowing an unproved statement to fewer objects, with its hard part untouched, can look like an advance, and so can restating it in equivalent form. Neither earns credit in the later rounds of the multi-agent proof skill `/math-proof:siege` (math-proof plugin for Claude Code). Starting at the round set by ESC_ROUND, the judge files such results in its running summary under "Standing results", but its progress test on the missing statement, the single claim still separating proved results from the goal, treats them as no progress.